"Compare these five vendor proposals" and "build me a quarterly planning deck" are requests that name an outcome rather than a procedure. Given such a request, Claude works out a plan of steps, carries the steps out, and hands over a tangible result across the person's files and tools. This division of labor, where the user describes the outcome and Claude handles planning and execution, is how Anthropic's product guide explains working in Claude Cowork.